**Cross-account Bedrock auth and background session cleanup**

Cross-account access on Bedrock was fixed in Claude Code 2.1.141 by no longer skipping a configured option when ambient AWS credentials resolve. The option, which now runs whenever it is configured, is:

```
awsCredentialExport
```

Five minutes is how long empty idle background sessions left behind by `←` last before the daemon retires them, also since 2.1.141. And the permission mode in effect carries over, rather than resetting to default, for background agents started with `←←` or `/bg`.